Governance for parallel Claude Code sessions has to come from configuration in the repo, because more sessions mean more output. Hooks and permission settings stored in the repo apply to all sessions. What a session does is logged, and it is attributed to the engineer who ran that session. A parallel session here is a full Claude Code instance working its own task in its own Git worktree.